mcp-server-fhir, the experimental FHIR server in the anthropics/healthcare repository, handles multi-rendition documents, meaning documents available in more than one format, differently depending on the tool called. `get_document_content`, which decodes text in-process, picks the text rendition. `save_document_for_extraction`, which writes an attachment to a temporary file for the `doc-extract` skill, picks the binary rendition.